The last `text` block of a Claude Sonnet 5.6 response is the one to parse when you use structured outputs. A `text` block that comes earlier can contain JSON that was never finished. After parsing, fetch each value by its key, because the fields might not appear in the order that your schema lists them. If you rely on `client.messages.parse()` in the Python or TypeScript SDK, wrap the call in error handling as well, since it can raise a JSON error.